"When would you use the [skill name] skill?" is the debugging question that Anthropic's "The Complete Guide to Building Skills for Claude" suggests putting to Claude when a skill doesn't trigger, meaning it never loads automatically. According to the guide, Claude will quote the skill's description back in reply. The author then reads that answer, notes what is missing, and adjusts the description to cover it.